**Q: Human handoff for hard support cases: who decides, and what does the person receive?**

In the escalation and human-in-the-loop design from Anthropic's financial services guide to building autonomous AI agents, Amazon Connect monitors sentiment and complexity scores and triggers escalation workflows when needed. The stated aim is a smooth handoff for complex issues.

Claude's contribution is a detailed summary. It includes the history, the resolutions already attempted, and recommendations. Alongside those summaries, the guide has Lambda functions enabling real-time expert guidance, which is delivered without interrupting the customer's experience.